**A Claude Code skill ran, but its frontmatter hooks did not**

A skill can define hooks, handlers that run automatically on lifecycle events, in its YAML frontmatter. Sometimes you or Claude invoke the skill and those hooks stay silent. Two conditions make Claude Code run a skill with none of its frontmatter hooks: an administrator's plugin-only lock, and a hook limit that the skill went past. Frontmatter that didn't parse is the remaining suspect once both are ruled out. To learn whether you're in this territory, stay in that session and type `/hooks`. A list showing none of the skill's hooks points to these causes.